An attorney at a deposition needs to see where each document is used and also needs room for matters an outline doesn't capture. A table with the header `| # | Bates | Description | Used in section |` covers the documents. Witness demeanor notes and strategic calls to make in the moment go in a separate bulleted part. In the `/deposition-prep` template from Anthropic's litigation-legal plugin (claude-for-legal repository), these are the exhibit list and "Notes for the attorney."